A session budget in Claude Managed Agents (beta) is a spending cap, stated in cents, that is part of the session-creation request. It cannot be added to a session that already exists. With the Anthropic Rust SDK, the budget therefore goes on the parameters before `create` is called. Here `agent_id` and `environment_id` identify an existing agent and environment.

```rust
use anthropic::types::beta::sessions::{BetaManagedAgentsBudget, SessionCreateParams};
use anthropic::types::beta::{BetaCurrency, BetaMonetaryAmount};

let cap = BetaMonetaryAmount::builder().amount("500").currency(BetaCurrency::Usd).build(); // $5
let params = SessionCreateParams::builder()
    .agent(&agent_id)
    .environment_id(&environment_id)
    .build()
    .budget(BetaManagedAgentsBudget::limit(cap));
let session = client.beta().sessions().create(params).await?;
```